# Decision guide: which shape does a Claude Code mod test stub return?

Under `claude plugin test`, a stub passed to `on` answers in Claude Code's place. Its name drops the `$.` prefix. The shape it returns depends on what it answers. In the stubs below, `'...'` marks text to fill in.

**A mods API call that hands nothing back.** Return `{ value: undefined }`. The stub `() => ({ value: undefined })` covers `$.command.register`, `$.tool.register`, `$.ui.toast`, `$.ui.log`, `$.ui.status`, `$.ui.close`, and `$.store.set`. The text of a toast or log line is in `e.text`.

**A mods API call that resolves to data.** Put the data under `value`:

| Call | Stub |
| :- | :- |
| `$.model.complete` | `() => ({ value: { isAnswered: true, text: '...', usage } })` |
| `$.process.run` | `($, e) => ({ value: { exitCode: 0, stdout: '...', stderr: '' } })` |
| `$.prompt.read` | `() => ({ value: { text: '...', cursor: 0 } })` |
| `$.session.messages` | `() => ({ value: [{ role: 'assistant', text: '...', toolUses: [] }] })` |
| `$.session.id` | `() => ({ value: 'abc123' })` |
| `$.agent.list` | `() => ({ value: [] })` |

Here `usage` is an object of token counts. A `process.run` stub finds the argument list in `e.argv`, and `cwd` and `timeoutMs` in `e.init`.

**An event.** Return the event's own result with no `value` wrapper:

| Event | Stub |
| :- | :- |
| `turn.start` | `($, e) => ({ turnId: e.turnId })` |
| `turn.complete` | `() => ({ text: '' })` |
| `prompt.submit` | `($, e) => ({ text: e.text })` |
| `prompt.fill` | `() => ({ isFilled: true })` |
| `session.send` | `() => ({ isDelivered: true })` |
| `session.receive` | `($, e) => ({ text: e.text })` |

For `session.send`, `e.to` is a string even if the mod passed `{ sessionId }`. Fire `turn.complete` with `$.turn.complete({ turnId: '...', reason: 'answer', answer: '...', durationMs: 0, isAborted: false })`, and `session.receive` with `$.session.receive({ origin: { kind: 'peer-send-message' }, text })`.